Getting into a tunnel and being allowed to use a tool are separate questions for MCP tunnels on Claude Platform, a research preview for private Model Context Protocol (MCP) servers. Keeping unauthorized clients away from the tunnel is the work of outer mTLS with IP validation, between Anthropic and the transport provider. Keeping already authenticated traffic from unauthorized tool use falls to OAuth on every MCP server. Each operates independently of the other and of inner TLS, the layer guarding payloads.